**An instruction I injected earlier said "reply in French" and no longer applies. Deleting that entry from `messages` seems cleanest. Any downside?**

There are two. In the Claude Messages API, editing or removing a mid-conversation system message (a `role: "system"` entry in `messages`, on supported models such as Claude Opus 5.6) that you already sent invalidates the prompt cache from that point forward. On models with preserved thinking, it also invalidates every later thinking block, and the request can get a 400 error.

Leave the French instruction where it is. To change it, append a new system message after the latest user turn:

```json
{ "role": "system", "content": "Reply in English from now on." }
```